**Dashboard specification: three panels for Claude Managed Agents operators**

This internal dashboard shows multiagent sessions in Claude Managed Agents (beta). Its backend sends `anthropic-version`, an API key and `anthropic-beta: managed-agents-2026-04-01` with each request.

**Panel 1: subagents.** Operators want to follow one subagent at a time. The data comes from session threads, which are per-subagent event streams found under `/v1/sessions/{session_id}/threads`. Selecting a row calls GetThread, `GET /v1/sessions/{session_id}/threads/{thread_id}`. The detail card displays the fields that the thread carries: `status`, `parent_thread_id`, `stats`, `usage` and `agent`. The card labels `agent` as a snapshot of the agent.

**Panel 2: attached resources.** A resource is an item attached to a session, such as a file. The table is filled by ListResources, `GET /v1/sessions/{session_id}/resources`. Expanding a row calls GetResource, `GET /v1/sessions/{session_id}/resources/{resource_id}`. A remove button sends `DELETE` to the same single-resource path; this is DeleteResource, and it takes the resource off the session.

**Panel 3: work queue.** This panel appears only for self-hosted environments. It shows the queue's depth, pending work and workers, taken from WorkQueueStats:

```bash
curl "$API_BASE/v1/environments/$ENVIRONMENT_ID/work/stats" \
  -H "x-api-key: $API_KEY" \
  -H "anthropic-version: 2026-10-21" \
  -H "anthropic-beta: managed-agents-2026-04-01"
```

`API_BASE` holds the base URL of the Claude API. A stop form takes a work ID and calls StopWork, `POST /v1/environments/{environment_id}/work/{work_id}/stop`, which stops a claimed work item. WorkQueueStats and StopWork both use `x-api-key` authentication.